# Intercompany Reconciliation with Claude Cowork and the Finance Plugin

At month-end close, entities within the same group compare what each has recorded about their dealings with one another. This is intercompany reconciliation, and Claude Cowork can carry it out. Cowork matches the balances in two entities' subledgers, sorts the differences into categories, and drafts journal entries (JEs) that carry a memo and a support reference. Claude Academy files this under Finance and puts it at about 10 minutes.

A ready-made starting point exists in the Finance plugin for Claude Cowork. The plugin streamlines finance and accounting workflows, from journal entries and reconciliation through financial statements and variance analysis, and it speeds up audit prep and month-end close. It ships with `/journal-entry` and seven other close-week skills, and it already knows how to match across ledgers and how to structure a JE.

Two of those skills answer different questions during close:

- `/journal-entry` prepares journal entries for month-end close, with proper debits, credits, and supporting documentation.
- `/variance-analysis` breaks financial variances down into their drivers and adds narrative explanations and waterfall analysis.

A controller who needs entries drafted for the differences between two subledgers wants the first. One who has to explain what drove a variance wants the second.

The plugin is not a prerequisite for reconciliation. In some organizations an admin manages plugins, and the Finance plugin may not be available yet. A user in that position can skip the installation, because a plain reconciliation prompt typed into Claude Cowork works without the plugin.